**Self-test: getting Claude Fable 5.2 to report on its work**

Setting: an agent on Claude Fable 5.2 audits a large documentation site for broken links through the Claude API. It uses progress updates, the short notes written before tool calls, which are in beta. Requests carry `display: "updates"` and the `thinking-display-updates-2026-08-18` beta. Try each exercise before reading its answer.

**Exercise 1.** The audit shows updates early on and then far fewer. Name two properties of the request or the task to inspect.

*Answer.* Look at the effort level and at the length of the tool-call chain. Higher effort makes Claude Fable 5.2 write fewer updates, and so does a long run of tool calls. A link audit over many pages is such a run.

**Exercise 2.** A colleague describes the example "Reminding a quiet agent to send progress updates" as "just a message." What is missing?

*Answer.* The example has two components. The first is a count of the tool-calling steps in which Claude wrote no update. The second is a turn-scoped system message that asks Claude for one. The colleague left out the count.

**Exercise 3.** State the difference between the two documented ways of getting more updates.

*Answer.* It is the location of the request. The first way places it in the system prompt. The second way sends it as a turn-scoped system message once silent steps have been counted.

**Exercise 4.** Would you count this step as silent?

```json
{
  "content": [
    { "type": "thinking", "thinking": "", "signature": "EqMBCkYICxIM..." },
    {
      "type": "tool_use",
      "id": "toolu_01A09q90qw90lq917835lq9",
      "name": "read_file",
      "input": { "path": "links.md" }
    }
  ]
}
```

*Answer.* From the user's view it is. With `"updates"`, a `thinking` block with text is an update, and this response has only an empty block, so the application has nothing to show.